UV-Vis spectrophotometer data has five native parsers listed in the allotropy library for conversion to Allotrope format. Only .csv is given for Thermo Fisher Genesys 30 (Vendor enum `THERMO_FISHER_GENESYS30`) and for Thermo Fisher NanoDrop 8000 (`THERMO_FISHER_NANODROP_8000`). Both .csv and .xlsx are given for Unchained Labs Lunatic (`UNCHAINED_LABS_LUNATIC`) and Thermo Fisher NanoDrop One (`THERMO_FISHER_NANODROP_ONE`). Thermo Fisher NanoDrop Eight (`THERMO_FISHER_NANODROP_EIGHT`) differs, with .tsv and .txt. The list belongs to instrument-data-to-allotrope, a skill of Anthropic's Bio-Research plugin.